While sketching onboarding screens, a product designer needs to know what a person will actually see when her company's software connects to Zoom. The answer depends on the OAuth flow that the engineers pick, according to the authentication-flows guide in the partner-built Zoom plugin from Anthropic's knowledge-work-plugins repository. Server-to-Server OAuth needs no user interaction, so a backend built on it has no connection step for a person to complete. Authorization Code, used by user-facing web apps, and Authorization Code + PKCE, used by single-page and mobile apps, both go through a user consent flow in which the person grants permission. Device Code, meant for TV/IoT devices and CLI tools, has the user enter a code on a separate device. If her team ships a TV app, that code-entry step is the one she has to design for.